**Q: My shell already exports `GOOGLE_CLOUD_PROJECT`. Do I still have to set a project for Claude Models on Google Cloud (Anthropic managed) in Claude Code? I also assumed I must pick a location.**

Neither is mandatory. `ANTHROPIC_GOOGLE_CLOUD_PROJECT`, which holds your Google Cloud project ID, is recommended but not required. When it is absent, Claude Code falls back to `GOOGLE_CLOUD_PROJECT`, so the value you already export would be used.

Location is optional as well. `ANTHROPIC_GOOGLE_CLOUD_LOCATION` controls the location that appears in the request URL, and Claude Code uses `global` when you leave it unset.